**Q: I've been fetching all the threads of a Claude Managed Agents session and filtering by status in my own code. Can the list request do that, ideally for two statuses at once?**

Yes. The request that lists a session's threads in Claude Managed Agents (beta) accepts a `statuses[]` parameter, which limits the result to threads that have the statuses you give. For more than one status, repeat the parameter once per value. This query string asks for running threads and idle threads:

```
?statuses[]=running&statuses[]=idle
```

The parameter is optional. A request without `statuses[]` returns threads of every status, which is the behavior you've been getting so far.